# Worked example: storing a recorded demonstration for Claude

In the demonstration pattern that Anthropic calls "Teach Mode" in Claude in Chrome, a person's recorded actions are given to Claude as context for a computer or browser use task. Anthropic's May 13, 2026 guide, which applies to the Claude 4.6 family and Claude Opus 4.7, models a recording with two Python dataclasses.

```python
from dataclasses import dataclass, field
from typing import Literal, Optional

@dataclass
class WorkflowStep:
    action: Literal["click", "type", "navigate", "scroll", "select"]
    description: str
    timestamp: float
    selector: Optional[str] = None
    coordinates: Optional[dict] = None
    url: Optional[str] = None
    screenshot: Optional[str] = None
    viewport_dimensions: Optional[dict] = None
    speech_transcript: Optional[str] = None
    value: Optional[str] = None

@dataclass
class SavedWorkflow:
    id: str
    name: str
    steps: list[WorkflowStep] = field(default_factory=list)
    description: Optional[str] = None
    start_url: Optional[str] = None
    created_at: float = 0.0
    usage_count: int = 0
```

Consider a workflow named "Submit expense report". Each captured action becomes one `WorkflowStep`, the fundamental unit of the model. Entering an amount produces a step with `action` set to `"type"` and the text in `value`. The final click has the description "Click the Submit button", a CSS selector or XPath in `selector`, `{"x": int, "y": int}` in `coordinates`, `{"width": int, "height": int}` in `viewport_dimensions`, and a base64-encoded image in `screenshot`. Narration, if captured, goes in `speech_transcript`.

A `SavedWorkflow` holds these steps in its `steps` list. Its optional `description` is an AI-generated summary, and `start_url` is optional too.

Suppose the Submit button has moved by playback time. Because playback is not strict replay, Claude uses the full demonstration as a guide, reasons about the live environment, and can locate the equivalent element rather than blindly clicking the stored coordinates.